A nightly job at a publishing house pulls Claude spending per employee from the `user_cost_report` endpoint of the Claude Enterprise Analytics API. The developer who inherited the job hears that the endpoint is "legacy" and wonders whether tomorrow's run will fail.

The legacy label did not end support. On October 29, 2026, Anthropic marked four endpoints of the Claude Enterprise Analytics API as legacy: `usage_report`, `cost_report`, `user_usage_report`, and `user_cost_report`. The Usage and Cost API became a legacy API on that date too. All of them remained supported.

That same day Anthropic launched the Usage and Cost Analytics API in beta, with the `analytics-usage-cost-2026-08-24` beta header and the `/v1/organizations/analytics/usage` and `/v1/organizations/analytics/cost` endpoints. It covers Claude Enterprise and Claude Console organizations and can group by user. The developer can keep the job running and plan a move, using Anthropic's migration guide for the Claude Enterprise usage and cost reports.